A data analyst has just installed a plugin that builds interactive explorer pages, and he is unsure what to type to get one.

For the Playground plugin in the Claude marketplace, the answer is a slash command. The plugin's skill is invoked with `/playground` followed by what the user wants to explore. The result is a playground, a self-contained HTML file with visual controls, a live preview and a copyable prompt.

The plugin's listing suggests four prompts to try: "create a playground for button design styles", "build a SQL query explorer for my users table", "make an interactive concept map for machine learning fundamentals" and "create a diff review tool for my PR changes".

The second one fits the analyst's work, so he types:

```
/playground build a SQL query explorer for my users table
```